`conflicting_memory_id` is a field on the `memory_path_conflict_error` returned by Claude Managed Agents memory stores (public beta, text documents that persist across sessions). The error comes with HTTP status `409` when `client.beta.memory_stores.memories.create` in the Python SDK is given a `path` where the store already holds a memory. The field identifies that existing memory. To change it, pass its ID to `memories.update`, which addresses memories by `mem_...` ID.